**Q: After the inventory-planner skill finishes my buy list, how does it wrap up, and will it keep pushing other features at me?**

The close is short and capped. In Anthropic's small-business plugin, inventory-planner ends with one line on what was decided: the total buy and the items about to run out. It then offers the most relevant next step with its exact trigger phrase, which is "reorder" (`/restock`) when you want the purchase orders drafted and sent end to end. Up to two more offers may follow, such as "cash forecast" (`cash-flow-snapshot`) or "pay the bills" (`/pay-the-bills`). The skill allows three offers at most and tells Claude never to repeat one you already declined in the session.